A team drawing up its tooling for Claude on Google Cloud's Agent Platform should check what each tool can reach. For Claude Models on Google Cloud (Google managed), application code can go through the Anthropic client SDK, and terminal tests can be written as cURL requests. One tool has to be crossed off the list, since this Google-operated offering is unsupported in it: the `ant` CLI. Work planned for `ant` needs the SDK or cURL instead.